Porting a Claude API spend-cap handler between languages means swapping one identifier, since every error code gets a class or constant named after it. For `enforced_spend_limit_reached` in the latest SDKs, Python has `anthropic.EnforcedSpendLimitReachedError`, TypeScript `Anthropic.EnforcedSpendLimitReachedError` and Ruby `Anthropic::EnforcedSpendLimitReachedError`. Three languages use an `Exception` suffix: Java (`com.anthropic.models.EnforcedSpendLimitReachedException`), PHP (`Anthropic\EnforcedSpendLimitReachedException`) and C# (`Anthropic.Models.AnthropicEnforcedSpendLimitReachedException`). Go uses `anthropic.ErrorCodeEnforcedSpendLimitReached`, and Rust uses `ErrorCode::EnforcedSpendLimitReached`. The namespace of another code's class might differ from these.